**A clean start instead of a condensed history**

A game studio's tools programmer has Claude porting a level editor over several days. Whenever the conversation fills up, her harness, the program that runs the agent, condenses the history and carries it forward. She wonders whether that step is needed, since the code, notes and test results already sit on disk.

Condensing history this way is called compaction. Anthropic's prompting guidance offers an alternative: when a context window is cleared, consider starting with a brand new context window instead of compacting. The reason is that Claude's latest models are extremely effective at discovering state from the local filesystem, and in some cases that ability is worth using over compaction.

To try it, she opens an empty session and is prescriptive about the start, for example: "Review progress.txt, tests.json, and the git logs."